# Four mistaken beliefs about signing out a Claude Enterprise member

Administrators of Claude Enterprise (claude.ai) organizations can sign a member out everywhere with the beta Admin API request `POST /v1/organizations/users/{user_id}/sign_out`. The following assumptions about it are wrong.

**"Anyone who is a primary owner is off limits."** The restriction covers only the primary owner of the organization making the request. Suppose Priya is the primary owner of a separate organization and holds the `user` role in yours. Your key with the `write:members` scope can sign her out, since only her role in your organization counts.

**"Every app loses access."** The request ends OAuth tokens issued for your organization, whichever app holds them, almost always immediately and within an hour at most. Claude Code or a third-party app that used such a token has to sign in again. An OAuth token issued to the person's account and not to an organization keeps working, and this request has no way to end it.

**"Their automated coding work stops."** Claude Code cloud sessions keep running, both on Anthropic's infrastructure and in self-hosted environments. Work in progress at the moment of the request, or starting soon after, can fail, yet the session itself continues. Routines that run on a schedule or on GitHub events go on starting new sessions. The **Sign out everywhere** action on the Members page of claude.ai organization settings leaves these running as well.

**"A browser that skipped two-step verification will keep skipping it."** The request clears the record of browsers on which the person chose to skip Claude's two-step verification, so the next sign-in on such a browser asks for the second step again. The opposite overstatement is also wrong, because a 200 response doesn't confirm that this clearing happened.